After a model upgrade, a home-renovation estimator behaves differently. On Claude Sonnet 4.6, its reasoning box opened with several richly detailed lines and then thinned out. On Claude Sonnet 5.6, the box sits blank for a while and then fills.

Both patterns are expected on the Claude API with thinking `display` set to `"summarized"`, where the `thinking` field carries a summary instead of raw reasoning. Depending on the model, that summary either streams while Claude thinks or arrives once the reasoning ends. Claude Opus 5.6 and Claude Sonnet 5.6 deliver each block's summary after the reasoning in that block ends, and no request setting changes this. On Claude Opus 4.6, Claude Sonnet 4.6, Claude Opus 4.5 and Claude Haiku 4.5, the first few lines are more detailed than the rest.

For live feedback on Claude Sonnet 5.6, the estimator can request thinking titles (`"titles"`) in place of summaries.